**Finding out who connected to a machine from Claude Desktop**

An administrator who wants to know which people reached a remote machine through Claude Desktop, whose SSH sessions run Claude Code remotely, should look on that machine. Desktop logs in over SSH, and its logins have the same appearance as logins made from a terminal. The record that answers the question is the SSH server's log kept on the remote machine.